**Getting a correct per-model token total in a TypeScript Agent SDK session**

Summing usage over every result of a streaming-input session overcounts, because each result's per-model totals are cumulative across the turns so far. The right number is the one on the most recent result. A resumed session adds a second thing to account for: the call that resumes it counts the per-model totals carried over from the session's earlier calls, not only its own work. Both behaviors belong to the `modelUsage` field of `SDKResultMessage` in the TypeScript Agent SDK (`@anthropic-ai/claude-agent-sdk`), typed as `{ [modelName: string]: ModelUsage }`.